**Q: New to this, so sorry if it's obvious. Say I've got my balances hidden in Claude's Personal Finance on my phone and I actually want to check a number. How do I see them again?**

You unlock them with your phone's own authentication. While privacy mode (the setting that hides balances in Claude's Personal Finance beta) is on, an iPhone user can show balances again by unlocking with Face ID or their passcode. On Android, the options are a fingerprint or the passcode. These unlock methods come from the Claude changelog entry of December 18, 2026, which introduced privacy mode, and they apply to the iPhone and Android apps.